**Upgrading a big repo to `anthropic` Python SDK 1.x. Plenty of bare `AnthropicBedrock()` calls. Can I just stick `aws_region="us-east-1"` on all of them and move on?**

Don't do it blindly. For each construction that lacks `aws_region=`, first check whether the deployment already supplies a region: look in env files, Dockerfiles, deployment manifests and AWS profile config. Where it demonstrably does, leave the call alone. Since `aws_region=` takes priority over those settings, a hardcoded value would override them.

Where nothing supplies a region, 1.x raises `ValueError`, so the call needs `aws_region=` or `AWS_REGION`. Hardcode `"us-east-1"` only after confirming that the implicit 0.x default was the region actually in use. If you can't tell, note the call site for whoever owns the deployment and don't guess.